**`tool.judge` under sec-default**

`tool.judge` is the Claude Code event that fires where auto mode is about to ask its classifier. An allow there could obtain what `tool.check` held, so the sec-default mod guards it under the same `allowModsToOverrideDenyRules` option and by the same two runs: the chain as it is, then the dispatch with the user tier left out. A person's plugin's allow never takes the classifier's place. This holds at a dialog too, because the event does not say what stands behind the ask, such as a server's ask rule or a classic hook's ask.